# Worked example: registering and testing a telemetry destination

An administrator wants to add an OpenTelemetry destination to her organization and confirm that it answers. She uses the telemetry destination endpoints in the Claude API's beta Organization reference.

She registers the destination first, then lists what the organization has. The list comes back newest first, and she could narrow it to the destinations that cover given workspaces.

```
POST /v1/organizations/telemetry_destinations
GET  /v1/organizations/telemetry_destinations
```

Next she runs a test.

```
POST /v1/organizations/telemetry_destinations/{destination_id}/test
```

One test span named `anthropic.test` goes to the destination, carrying the destination's registered headers. It is sent once, with no retries, and the API reports how the destination answered.

The call returns 200, but she does not read that as a pass. This endpoint responds with 200 whether or not the destination replied with a 2xx status. The outcome is in `result`, which has one of two types:

- `success`
- `failure`, with the reason given in `error`

Suppose her first test shows `failure`. She reads `error`, fixes the problem and wants to try again. She waits 10 seconds, because a second test of the same destination that comes sooner may be answered with status 429.

The failed test left nothing to clean up. Testing does not change the destination's configuration, its `state` or its `delivery_health`. Had the destination been disabled, she could still have tested it.